A researcher imported simulation code onto a branch that shares no history with the default branch. He asked Claude to start a deep review for him from the shell, and it was refused.

The difference lies in who runs the command. With no merge base, Claude Code's ultrareview (a research preview) falls back to reviewing the whole repository, and that needs his consent. Typing the subcommand himself supplies it:

```bash
claude ultrareview
```

Running `claude ultrareview` personally counts as agreeing to both the whole-repository fallback and the billing and terms prompt, so the run doesn't pause to confirm either. When Claude runs the subcommand on his behalf, for example through the Bash tool, Claude Code refuses the whole-repository review. Since no billing prompt will stop his own run, he should know beforehand that it uses a free run or usage credits.